A chat interface that streams Claude's reply needs a different change on each Google Cloud offering. Adding `"stream": true` to the request body is the method on Claude Models on Google Cloud (Anthropic managed), where Anthropic operates the Claude API. Calling a dedicated streaming endpoint is the method on Claude Models on Google Cloud (Google managed), which runs on Google Cloud's Agent Platform, and that endpoint's URL ends as follows:

```text
:streamRawPredict
```